The 14-model list for async tools is the longest that any platform offers, and four platforms share it: the Claude API, Claude Models on Google Cloud (Anthropic managed), Claude Models on Google Cloud (Google managed), and Microsoft Foundry (hosted on Anthropic). Async tools let a Messages API conversation continue while a slow tool runs. The list has Claude Fable 5.2, 5.1 and 5; Claude Mythos 5.2, 5.1 and 5; Claude Opus 5.6, 5.5, 5 and 4.8; Claude Sonnet 5.6, 5.5 and 5; and Claude Haiku 5.5.